The AgentMail connector links to Claude through OAuth, an authorization sign-in that here uses the person's AgentMail console identity. Because the connection is made this way, no API key has to be entered in Claude. AgentMail's listing says connecting takes seconds, and anyone without an account can sign up for free at console.agentmail.to.